Finding out which model powers a Managed Agents agent means reading one level down in the response, at `model.id`. A request to the Claude API's beta `POST /v1/agents` endpoint (header `anthropic-beta: managed-agents-2026-04-01`) may pass the model as a string such as `claude-opus-5-5` or as a configuration object, but the returned agent gives it as an object. Next to `id` are the `effort`, `inference_geo` and `speed` settings. That combination of identifier and configuration has the type name `BetaManagedAgentsModelConfig`.